**Decision guide: when the saas-msa-review skill has Claude ask, stop or carry on**

The saas-msa-review skill, part of the commercial-legal plugin in Anthropic's claude-for-legal repository, sets out several points at which Claude must make a choice while reviewing a SaaS agreement. The team's configuration is its commercial-legal CLAUDE.md file.

*Are matter workspaces on?* Claude checks `## Matter workspaces` in the practice-level CLAUDE.md. When `Enabled` shows `✗`, the default for in-house users, it carries on with practice-level context and the matter machinery stays invisible. When workspaces are enabled but no matter is active, it asks which matter the review is for, and the user either runs `/commercial-legal:matter-workspace switch <slug>` or says `practice-level`.

*Is the company's side clear?* A counterparty selling its SaaS platform puts the company on the purchasing side; a company that is itself the SaaS vendor is on the sales side. In unclear cases, such as a reseller arrangement or a white-label deal, Claude asks. It then reads `### Sales-side playbook` or `### Purchasing-side playbook` and states the side in its output, so the reviewer can see which playbook was used.

*Has that side been set up?* A side marked `[Not configured]` halts the review. The user is told to run `/commercial-legal:cold-start-interview --side <side>` before it can go further.

*Does the playbook cover the term at hand?* If a SaaS-specific term arises that CLAUDE.md doesn't address, for instance the longest acceptable auto-renewal notice window or whether a vendor may retain anonymized derivatives, Claude asks for the team's position, writes the answer into that file and proceeds.